Between shifts, a line cook who invests part of his pay on etoro wants a quick picture of where he stands: what he holds, how much is in his account, and how a commodity's price today compares with its past prices. He would rather ask in a sentence than look up each item separately.

With the etoro connector, etoro's official link between an etoro account and Claude, he can ask Claude about all of these. According to etoro's listing on the Claude marketplace, the connector covers his portfolio, his open positions and his balances. It also covers live and historical prices across stocks, ETFs, crypto and commodities. He can further ask how etoro's Popular Investors are positioned. After connecting his account, he might type, "What are my open positions, and what is my balance?" and then follow with a question about historical prices.